**A letter to a colleague about platform names that look alike**

Hi Priya,

You asked why two people gave you opposite answers about which models support Claude's browser use tool, the toolset that lets Claude navigate and act on webpages in a browser we run. They were probably describing different platforms with similar names. Everything below refers to the Messages API.

Amazon Bedrock and Amazon Bedrock (bedrock-runtime) have separate lists. Claude Mythos 5 shows the difference: Amazon Bedrock lists it for browser use, while bedrock-runtime does not. It is also unlisted on Claude Platform on AWS and on Microsoft Foundry (hosted on Azure).

Our deployment is on bedrock-runtime, so here is that list in full. It has Claude Mythos 5.1 and 5.2, Claude Fable 5, 5.1, and 5.2, Claude Opus 4.8, 5, 5.5, and 5.6, Claude Sonnet 5, 5.5, and 5.6, and Claude Haiku 5.5.

Claude Platform on AWS is a third name with its own list. Remove Claude Mythos 5.2 and Claude Mythos 5.1 from the bedrock-runtime models and you have it exactly.

Microsoft Foundry splits by host. Foundry hosted on Anthropic lists Claude Fable 5.2, Claude Fable 5.1, and Claude Fable 5 for browser use. Foundry hosted on Azure lists none of the three, even though bedrock-runtime and Claude Platform on AWS both list them all.

When someone next tells you a model "works on Bedrock" or "works on Foundry", ask for the words in parentheses.

Best,
Daniel